Public Company skills for Anthropic's corporate-legal plugin are described by its cold-start-interview skill as not yet shipped. When the Public Company module is active, Claude's closing message says: "Public Company skills are coming in a future release — the practice profile section is ready to populate when they ship." The practice profile is the config file in which the interview stores the user's answers.